**An agent finished its task, and the transcript is still there**

A transcript outlasts the work it records in Claude Managed Agents (beta), staying on Anthropic's servers up to the moment you delete its session. Deletion is one of the controls over it, alongside the workspace's API keys and two Claude Console roles, Developer and Admin. This persistence is tied to the feature's zero data retention (ZDR) status, which is not eligible unless Managed Agents is self-hosted under Legacy ZDR. The stored record is called session history.